To show customers how much of their monthly allowance a draft consumed, a newsletter-writing service counts the characters that Claude streams back and divides by a guessed factor. The figure is only an estimate of the tokens generated.

The real count is part of the final message. In the Anthropic PHP SDK, `MessageAccumulator` rebuilds that message from the stream's events, usage included, and `$message->usage->outputTokens` gives the number of output tokens.

```php
use Anthropic\Lib\Streaming\MessageAccumulator;

$stream = $client->messages->createStream(
    model: 'claude-opus-5-6',
    maxTokens: 64000,
    messages: [['role' => 'user', 'content' => 'Draft the spring newsletter']],
);

$accumulator = MessageAccumulator::forMessages();
foreach ($stream as $event) {
    $accumulator->accumulate($event);
}
if (!$accumulator->isComplete()) {
    throw new RuntimeException('The stream ended early');
}

$message = $accumulator->message();
echo $message->usage->outputTokens, "\n";
```

The `isComplete()` check comes first so that a stream that ended early isn't counted. Named parameters need SDK v0.5.0+.